**The two IAM roles for Anthropic's CMEK service account**

Cloud KMS CryptoKey Encrypter/Decrypter (`roles/cloudkms.cryptoKeyEncrypterDecrypter`) and Cloud KMS Viewer (`roles/cloudkms.viewer`) are the two roles that Anthropic's service account needs on a Google Cloud KMS key used for customer-managed encryption keys (CMEK). Both go to `anthropic-cmek-client-us@gcp-anthropic-cmek-clients.iam.gserviceaccount.com`. The grant is scoped to the key itself, not to the key ring or the project.